A student setting aside time for Claude Academy's course on responsible AI collaboration should plan on about 3 hours. That time covers 5 lessons and 1 quiz, all directed at AI fluency skills for learning, career planning, and academic success. The course with this length and format is AI Fluency for students, in the Claude for higher education collection.